**I assumed that using Claude Code with Vertex meant exporting a pile of environment variables in my shell profile. Do I still need those if I go through the login wizard?**

No. The Google Vertex AI login wizard in Claude Code, which connects to Google Cloud's Agent Platform (the Google managed Claude service), writes its result to your user settings file, so exporting variables by hand is unnecessary. Along the way it checks which Claude models your Google Cloud project is able to invoke and gives you the chance to pin them. Environment variables are the alternative for setups that skip the wizard, such as CI or a scripted rollout.